Demand for rich user interfaces inside conversational AI products was part of the case that SEP-1865 made for MCP Apps on 2025-11-21. As further validation, the proposal pointed to a toolkit released in November 2025 that let developers create interactive applications within ChatGPT while relying on the Model Context Protocol as the backbone. That toolkit was OpenAI's Apps SDK.